An Admin at a retailer has a finished analysis of how the merchandising team uses Claude, and she has been pasting screenshots of its charts into chat for the team's manager. The manager keeps asking to click into the charts himself.

On Claude Enterprise, smart reports can be shared with individual users in the organization. She clicks "Share" on the report and adds the manager. If the org-level "Allow attribution to individual users" toggle is on, she can also turn on the optional "Allow attributed view for people you share with" toggle.

The report opens only through the sharing link, so the manager needs that link. Only the people the report is shared with, and admins who can already view reports, can open it. If he forwards the link to a buyer who is neither, she can't open it until she is added.